Two lab partners who both work with gene editing argue over coffee. One wants to use existing editing methods in a clever new way, and the other wants to build better editing tools. They ask whether these are really the same kind of project.

The Intuition Pumps framework in the scientific-problem-selection skill, from Anthropic's Bio-Research plugin, places both under one pillar, Perturbation, but on different dimensions. Perturbation Logic means novel ways to manipulate biological systems, and its example is using CRISPR for deep mutational scanning. Perturbation Technology means new tools for manipulation, such as developing base editors or creating whole-genome CRISPR libraries. The first partner leans toward Logic and the second toward Technology. The framework draws this distinction because knowing which area resonates with a scientist can help identify their niche and guide the search for ideas.